**Why a string comparison stopped matching**

Kenji maintains a dashboard for a Claude Enterprise organization that highlights uploads flagged for leaking secrets. His code looks for `credential_exposure`, but after a teammate added a header, the responses say `credential-exposure` and nothing gets highlighted.

The added header is the Claude Plugins API beta header:

```
anthropic-beta: ce-plugins-2026-09-01
```

On requests such as Create Plugin (`POST /v1/organizations/plugins`), this header is accepted but not required. Sending it changes how the `reason` value in a Plugin's `content_scan` (the scan of the served version's content) is spelled: each value arrives with hyphens in place of underscores.

Kenji can keep the header and match the hyphenated forms. He can also remove it, in which case the request must send `anthropic-version`. The Plugins API is limited to Claude Enterprise organizations without HIPAA readiness enabled.